# Frequently Asked Questions: Programmatic Tool Calling in the Claude API

**What problem does programmatic tool calling address?**
Ordinary tool use handles one call per round trip. Claude requests a tool, the tool's result is placed in Claude's context, Claude reasons about it, and only then does it request the next tool. A chain of such calls adds latency at every step and adds tokens with every result, even though most of those intermediate results are never used again.

**What does Claude do differently?**
Claude composes the calls into a script. That script runs in the code execution container, the environment in which the Claude API executes code on the server side, so a whole series of calls no longer needs one pass through Claude's context per call.

**What happens when the script reaches a tool call?**
The container pauses and the call executes. Its result is then handed back to the running code, which continues from where it stopped.

**Does Claude read each result as it arrives?**
No. Results of calls made from the script go to the script and stay out of Claude's context. The script works on them with normal control flow, such as a loop over a list or a condition that discards unwanted entries.

**What does Claude see in the end?**
Only the script's final output returns to Claude. If a script calls an inventory tool for forty products and outputs the three that are out of stock, Claude receives those three entries and none of the forty raw responses.

**Do the tools still run?**
Yes. Every call that the script makes is executed. The change is in where the results go and in what decides the next step: running code takes over from a fresh round of reasoning.